An admin configuring a Claude Tag custom gateway will not find agent IDs (`cagt_`) in the console, because it does not list them. What the console does show is the start of the organization's agent token subjects, `wimse://identity.anthropic.com/org/<YOUR_ORG_ID>/agent/`, labeled **Subject prefix**, together with the **Control subject** used by the connection check that runs when a gateway is connected. Both values appear in Claude Tag admin settings, in the **Connect a gateway** dialog.